**Sending `tools/list` to check an MCP App link**

A `tools/list` request shows whether a tool on an MCP server points at its MCP App, the interactive UI that a host renders for that tool. With the quickstart server listening on port 3000, send it as a POST to `/mcp`:

```bash
curl -sS -X POST http://localhost:3000/mcp \
  -H 'Content-Type: application/json' \
  -H 'Accept: application/json, text/event-stream' \
  -d '{"jsonrpc":"2.0","id":2,"method":"tools/list","params":{}}'
```

In the response, the entry for the tool (`roll_dice` on the quickstart server) should end with a `_meta` object that names the `ui://` resource holding the UI.